Mirela, a freelance web developer, juggles four client repositories. Some of the outside tools she gives Claude belong to one client, some she wants everywhere, and one should reach a client's whole team. She wonders whether Claude Code can keep these apart.

It can, through MCP server scopes. An MCP (Model Context Protocol) server gives Claude Code tools beyond its built-in set, and `claude mcp add` writes each server's details to a configuration file at one of three scopes, chosen with the `--scope` flag:

- `local` is the default. The server is private to her and active only in the current project.
- `user` keeps the server private to her but active in all her projects.
- `project` shares the server with teammates.

For a tool that belongs to one client, she omits the flag. For her everyday tools she passes `--scope user`, and for the team's tool she passes `--scope project`.